The suffixes `/archive` and `/redact` mark two actions in the raw HTTP API for Claude Managed Agents memory stores (public beta). Both are sent with `POST`:

```
POST   /v1/memory_stores/{memory_store_id}/archive
POST   /v1/memory_stores/{memory_store_id}/memory_versions/{version_id}/redact
```

Archiving applies to a whole store, stops it from being attached to new sessions, and has no unarchive. Redacting scrubs the content of one memory version, an immutable historical snapshot. These requests use the `agent-memory-2026-07-22` beta header; sending `managed-agents-2026-04-01` alongside it returns a 400.